A support agent who is asked "where in your app do I raise the cap or disconnect billing?" has to point outside the product. Under Linked billing (Claude API, beta), approving a developer's app, setting any spend cap for it, and unlinking it all take place on pages that Anthropic runs. The spend cap is the monthly amount the app can bill that customer. Once approval is done, cap changes and unlinking are made on the customer's Linked platforms page, at https://platform.claude.com/keys/linked-platforms.